Four monitoring needs around Claude API usage and cost each point to a partner integration. For an agentless setup with dashboards and alerts available out of the box, the match is Grafana Cloud. Automatic tracing and monitoring come with LLM Observability from Datadog. Querying and visualizing data in depth through OpenTelemetry leads to Honeycomb. Tying usage and cost to Jira work items is the job of Tempo.